Datadog Agent Observability is available to buy through the Claude Marketplace. An organization that has an existing Anthropic commitment can apply that commitment to the product. The Marketplace listing for this AI observability product from Datadog also invites prospective buyers to get in touch: "Contact our team to find the right path for your organization."